An administrator at a software consultancy ships one shared list of MCP servers to every laptop and had used an allowlist to keep a legacy ticketing server from loading. After updating the company's third-party (3P) Claude Desktop deployment, he finds that server running again.

Claude Desktop v1.46388.1, released 2026-09-04, changed this behavior for 3P deployments. Claude Code's `allowedMcpServers` setting came to govern only servers that users add themselves. A server from a `managed-mcp.json` file that the allowlist used to filter out loads as of that release.

The way to keep it off is `deniedMcpServers`, so he lists the ticketing server there. He should also look in the right place for the allowlist: `allowedMcpServers` lives in Claude Code's `managed-settings.json`, not in the managed-configuration schema.